A DevOps contractor is filling in the webhook form in a client's GitLab project. She has pasted the URL and token that Claude gave her and now faces a choice of events to enable. Her goal is for the client's plugins on claude.ai to refresh after each change lands.

Organization sync, the claude.ai feature that distributes plugins from a repository called a marketplace, needs **Push events** on a webhook added by hand. In the project's **Settings > Webhooks**, she turns on **Push events** for the webhook and saves it. From then on, the marketplace syncs when someone pushes to the default branch. Pushes to other branches don't start a sync.

This manual step arises when the access token in the organization's GitLab configuration, a public beta feature, can't create the webhook itself.